Searching the Python SDK for `NUDGE_TURN` is how a developer of a theater lighting-cue agent on `claude-haiku-5-5` spends a puzzled afternoon. He wants the agent reminded to seek advice once it understands the script but before it fixes a design.

`NUDGE_TURN` is a constant that he defines in his own code. It belongs to the mid-conversation nudge for the advisor tool (beta, Messages API, header `advisor-tool-2026-03-01`), in which an executor model consults a stronger advisor model. The value names the assistant turn that the reminder precedes when no advisor call has happened yet. The default, 2, typically lands after the executor has oriented on the task and before it has committed to an approach.

```python
NUDGE_TURN = 2  # inject before this assistant turn if no advisor call yet

# at the end of each loop iteration; turns count from 1
if turn == NUDGE_TURN - 1 and not advisor_called:
    messages.append({"role": "user", "content": NUDGE_TEXT})
```

`NUDGE_TEXT` holds the reminder, and `advisor_called` tracks earlier calls. An executor that normally consults later needs a higher value.